**Plain Helm, no Argo CD. What command makes MCP tunnel setup run again after I remove the stored domain?**

On a Claude Enterprise MCP tunnel with a setup-issued server certificate, run an upgrade with `setup.force=true`, filling in the chart version and digest that you recorded:

```bash
helm upgrade mcp-tunnel \
  oci://us-docker.pkg.dev/anthropic-public-registry/charts/tunnel:<chart-version>@<chart-digest> \
  -n mcp-tunnel \
  -f values.yaml --set setup.force=true &&
  kubectl -n mcp-tunnel rollout status deployment/mcp-tunnel &&
  kubectl -n mcp-tunnel get pods -l app.kubernetes.io/component=gateway
```

The two chained `kubectl` commands show the rollout status and list the gateway pods. Have the command ready before you remove the stored domain, since new pods can't start until setup passes. Substitute your install name for `mcp-tunnel` if it differs. Research preview tunnels in claude.ai follow this procedure only on release 3.0.0 or later.